**Prompt Review: A Vendor Negotiation Request for Claude Cowork**

A procurement lead submitted this draft prompt for Claude Cowork: "Look at these two contracts and help me get ready to negotiate." The reviewer recommended replacing it with Claude Academy's version:

```
Compare the current agreement to the renewal proposal and summarize every material change as a redline table (clause, current, proposed, our position). Then write the negotiation brief: our leverage, their likely pushback, three asks ranked by value, and the walk-away line. Keep it to one page I can take into the call.
```

**Comment 1: the draft names no columns.** Spelling out clause, current, proposed and our position means nothing slips through, and Legal can scan the table in two minutes.

**Comment 2: the draft asks for no ranking.** Requesting three asks ordered by value tells the negotiator what to trade and what to hold.

**Comment 3: the draft has no decision point.** A brief is unfinished until it states when you would leave the table, and the walk-away line supplies that.

**Comment 4: ground it in your own spend data.** The argument should be built from your numbers, not from the vendor's slide.

**Two optional additions.** If the team has an example it likes, put it in the working folder, and Cowork will match its structure and voice. Appending "flag anything you're not confident about" to the prompt shows the reviewer where to look first when checking the draft.